While drafting a briefing on enterprise AI, a technology journalist hits an apparent conflict: how can an AI company watch for abuse of its models if it keeps none of the customer's data? Anthropic's stated answer is Enterprise Frontier Safeguards (EFS), in public beta as of November 23, 2026. According to Anthropic, EFS provides state-of-the-art detection of sophisticated misuse while remaining compatible with zero data retention (ZDR). Anthropic explains ZDR this way: neither Anthropic nor any cloud providers retain enterprises' data.

KPMG's Todd Lohr, interviewed by Anthropic in a piece published that day, described how the arrangement would work for his firm. KPMG will be able to retain data in cloud infrastructure it controls, and automated misuse review flags signs of serious misuse for KPMG's own team to review. The journalist should attribute "state-of-the-art" to Anthropic, since it is Anthropic's description.